A systems administrator is tired of alerts that flag her normal maintenance work because a generic rule cannot tell her routine apart from an intruder's. She asks how a tool could learn what is ordinary at her company.

Artemis, a cybersecurity startup featured in an Anthropic case study, takes this approach. Its Claude-powered agents do not apply generic rules. They build a living model of each customer's environment, covering every entity, asset, behavioral baseline (the normal pattern of activity) and cross-source relationship. When a new event arrives, Artemis evaluates it against the full context of the user, the system and the organization, not just a static set of rules. The case study says this context is what makes the detections effective.